A number theorist has an ambitious idea that would need an AI model working alongside him for most of a semester. He asks a colleague whether anyone funds that kind of sustained use.

Anthropic does, through AI for Science, its grant program for ambitious research. The program funds months of sustained work, and the support takes the form of extra usage credits. Anthropic says it has backed hundreds of projects so far across institutions and scientific domains.

The program is tied to the Claude Team plan for scientists, Anthropic's discounted plan for academic and nonprofit research groups, where mathematics is among the eligible fields. A group on that plan applies for extra usage credits through AI for Science when a project outgrows its existing capacity.